The Claude Code plugin for Claude for commerce ships with the blueprint, Anthropic's open-source reference implementation of a shopping agent and a merchant agent. It reads your clone of the repository, hosted at https://github.com/anthropics/commerce-agents, and treats that code as its reference. From there it builds a commerce agent against your own systems. The repository README holds the installation instructions.